**Decision Guide: Choosing a Skill in the AppFollow AI Toolkit**

The AppFollow AI Toolkit, a plugin in the Claude marketplace, gives analysts workflows over the AppFollow MCP that run in the user's own OAuth-authenticated session. Its stated purposes are to find and track apps, to understand users' complaints and to surface keyword opportunities. Three of its skills answer three different questions.

**What are users unhappy about, and is it changing?** Choose `feedback-analysis`. This skill analyzes feedback for an app or a collection over a time window. It ranks the top bugs and feature requests, calls out anomalies, shows rating, volume and sentiment trends, and gives KPIs with deltas against the previous window. The `/feedback-analysis` command also accepts a chosen subset of a collection's apps, which suits a question about only some of them.

**Where could one app's store listing do better in search?** Choose `aso-audit`, where ASO means app store optimization. It covers one app on the App Store or Google Play, works per market and is read-only. Keyword gaps against search rivals, terms close to page one, top terms in the text and listing fill are among its eight scored checks.

**Who does the app actually compete with?** Choose `competitors` or the `/competitors` command. The search for real competitors covers one region, and the skill works on one or both platforms. The competitors that get chosen are added to tracking. The resulting audit covers category position, 30-day rating velocity, newly discovered rivals and share of search across live store results.